A move from 25% to 60% on an internal accuracy benchmark was, for OffDeal CEO and founder Ori Eldarov, "a massive climb just from switching a few lines of code." The benchmark scores Archie, the investment bank's agent, on complex, multi-part M&A queries, and Eldarov noted that 60% is a composite score across qualitative and quantitative rubrics, not a simple pass/fail rate. In Anthropic's OffDeal case study, he credited the gain to just switching to the Claude Agent SDK.